Do I need to hand my API key to a partner if I want to pay for the Claude usage in their app myself?

No. Linked billing, offered by Anthropic, lets you pay for Claude usage in a partner's product from your own Claude Platform organization without sharing an API key. You link your organization in the product instead, and Anthropic bills you directly for the usage. The feature is in beta, and it is separate from Claude Marketplace purchases, which put an Anthropic commitment toward the partner's product. It also works only where the partner's product supports it and where Anthropic bills your Claude Platform organization directly.